Much of a long history textbook has nothing to do with a question about one trade route. A developer can help current Claude models (including Claude 4.6 and later models and Claude Haiku 4.5) set the unrelated chapters aside by splitting the request in two. The technique is called grounding responses in quotes: Claude pulls the pertinent passages out first and only then answers from them. After the book's text, the prompt could end like this:

```text
Find quotes from the textbook that are relevant to the trade route. Place these in <quotes> tags. Then, based on these quotes, list what was traded along it. Place your list in <info> tags.
```